An environment variable named `SONATYPE_GUIDE_TOKEN` holds an API token that comes from guide.sonatype.com. Its purpose is authentication: a Claude Code plugin that connects to Sonatype's hosted MCP server relies on the token set in this variable. The plugin, found in the Claude marketplace, is Sonatype Guide.